An auction house generates live lot commentary with Claude Fable 5.2 and wants it quick. If a call fails, the code copies the whole request and resends it to Claude Opus 4.8, and those retries now return errors.

The culprit is `speed: "fast"`, which requests fast mode. Fast mode is not available on Claude Opus 4.8, where the setting returns an error, so leave `speed` out of the retry. Claude Fable 5.2 supports fast mode in Messages API requests, billed at fast mode prices, and what to send depends on the platform. In Claude Managed Agents, `speed: "fast"` should be removed.

A team that doesn't want fast mode should remove `speed` when migrating. The house's catalog-writing requests never set `speed: "fast"` and need no change, because fast mode is opt-in.